**We're shutting the office for two weeks and want our Claude agent's scheduled deployment to sit idle. Can it be put on hold, or do we tear it down?**

Put it on hold. A scheduled deployment in Claude Managed Agents can be paused, so a temporary break doesn't require removing it.

Removal is a separate action. If you declare deployments as files with `ant apply` (CLI 1.30.0 or later), the `--prune` flag removes resources that are listed in the `claude-lock.json` lockfile but are no longer declared in any file. Deleting the deployment's file and pruning would therefore remove the deployment itself. For a two-week closure, leave the file in your repository and pause the deployment.